**Normalized values, screen pixels, or something else? I need the units for computer toolset coordinates.**

They are pixel positions in the full screenshot that your driver returns. In the beta computer toolset of the Python and TypeScript SDKs, that frame covers every point Claude sends: each `coordinate`, each `start_coordinate`, and both corners of a `zoom` `region`. The SDK hands these values to your driver's methods exactly as they arrived, with no conversion.

A `zoom` call doesn't shift the frame. After your driver returns a zoomed image, the next points Claude sends still refer to the full screenshot and not to the zoomed picture. With 1280x720 full screenshots, `[640, 360]` means the same spot before and after a `zoom`.